When Claude Code keeps exiting with `Claude Code couldn't restart`, the useful evidence for a report is the operating system's error. It is written on a line beginning `Failed to relaunch:` in a debug log, provided the failing restart comes from a session launched with that log turned on. To capture it, launch from the shell with `claude --debug-file claude-debug.log`, then look for the file in the directory where you ran the command.